Claude Platform on AWS uses Claude API endpoints directly and has full feature parity with the first-party Claude API, apart from its listed feature limitations. Anthropic operates both platforms, so most new features and beta headers become available without a separate integration step. To use a beta feature, pass the standard `anthropic-beta` header as on the Claude API.